End-to-end verification of a tunnel built with the MCP tunnels quickstart (Claude Platform, research preview) happens in the Claude Console, after a session has been created with the tunneled MCP server attached to its agent. The check is a single message to Claude, and success looks like two things in order: a tool call, then the result of that call. The message names the sample server's tool and reads "Use the hello tool to greet tunnel."